**`result.result.error.error.type` in the Python SDK**

`result.result.error.error.type` names the kind of error behind an `errored` result from the Claude Message Batches API. A value of `invalid_request_error` means the request body has to be corrected before it is sent again. Any other value is treated as a server error, and that request can be retried as it stands.

```python
import anthropic

client = anthropic.Anthropic()
for result in client.messages.batches.results("msgbatch_01HkcTjaV5uDC8jWR4ZsDV8d"):
    outcome = result.result
    if outcome.type == "errored":
        if outcome.error.error.type == "invalid_request_error":
            print(f"Validation error {result.custom_id}")
        else:
            print(f"Server error {result.custom_id}")
```